**Total beginner question. My project won't fit in a single Claude context window, so how many prompts should I write?**

Write two. One prompt is used only for the very first context window, and its job is to have Claude lay down a framework: the tests and the setup scripts. The second prompt serves every window after that and has Claude iterate on a todo-list. So the opening session produces things like a structured test file (for example `tests.json`) and a script that gets the project running (for example `init.sh`), and each later session works through todo items on top of that groundwork. This split is recommended for any Claude task that spans multiple context windows.